Managed Agents sessions on Claude Platform can be recorded with OpenTelemetry (OTel), a vendor-neutral standard in which a trace is the full record of one request and a span is one step within it. That support is listed with the status Available on exactly three platforms: the Claude API, Claude Platform on AWS, and Claude Models on Google Cloud (Anthropic managed). A developer who needs these session traces picks from those three, since the other four platforms with OpenTelemetry support have no Managed Agents entry.